`uploaded.id`, the ID returned by one `client.files.upload` call, can serve a whole series of questions about a document. In the Anthropic Python SDK (0.124.0 or later), each question gets its own `client.messages.create` call with a text block and a `document` block carrying that same `file_id`, and `client.files.delete` cleans up at the end. The Claude Files API spares you the repeated upload; the content used in messages is still billed as input tokens.

```python
import anthropic

client = anthropic.Anthropic()

uploaded = client.files.upload(
    file=("contract.pdf", open("contract.pdf", "rb"), "application/pdf"),
)

for question in ["What is the termination clause?", "Summarize the payment schedule."]:
    response = client.messages.create(
        model="claude-opus-5-6",
        max_tokens=16000,
        messages=[{
            "role": "user",
            "content": [
                {"type": "text", "text": question},
                {"type": "document", "source": {"type": "file", "file_id": uploaded.id}},
            ],
        }],
    )
    print(next((b.text for b in response.content if b.type == "text"), ""))

client.files.delete(uploaded.id)
```